Editing a Word file so that every insertion and deletion is marked for review takes six stages when Claude follows the redlining approach. A markdown copy of the document comes first, followed by listing and grouping all needed edits. Next come reading the documentation and unpacking the .docx, applying the edits batch by batch, repacking the file, and checking the finished result. This sequence is the tracked changes workflow of the docx skill, which ships with the resume-generator demo in Anthropic's claude-agent-sdk-demos repository on GitHub.